A security engineer at a game studio goes looking for a product setting that blocks coding sessions from calling unknown servers. The studio's sessions run on its own machines, and he assumes a switch exists somewhere.

No such switch covers this. In Claude Code self-hosted environments (public beta, Team and Enterprise plans), sessions run on runners that the operator deploys inside their own network, and the product can neither verify nor enforce default-deny egress, meaning a network policy that permits only listed destinations. The operator has to apply it at their own network boundary, and has to do so on every environment.

The reason is that session code is model-directed and can attempt connections to arbitrary hosts. A default-deny rule at the network layer bounds where those attempts can land, so he places the runner and session containers in a segment with restricted outbound traffic.